**Q: We blocked the Slack connector and WebFetch is off under our HIPAA configuration. So Claude Code can't get data to Slack anymore, correct?**

Not correct. Blocking the Slack connector stops Claude from using that connector, but a shell command or hook that Claude Code starts on the developer's computer can still connect to Slack. WebFetch being off doesn't change this either. The programs Claude Code launches locally, such as shell commands, hooks, local MCP servers, and programs a mod starts, keep the developer's own access to files and services. Limiting what runs and which hosts shell commands can connect to takes restrictions in managed settings. For anything else on the computer, use your device management and firewall tools.